**Rough cost and size limits for a bulk job**

*About 10M input tokens and 2M output tokens in total. Claude Fable 5.2 or stay on Claude Fable 5.1?*

Claude Fable 5.2 is cheaper. Prices per million tokens, in USD:

| | Fable 5.2, Mythos 5.2 | Fable 5.1, Mythos 5.1 |
|---|---|---|
| Input | $8 | $10 |
| Output | $40 | $50 |
| Prompt cache reads | $0.20 | $0.25 |

Without caching, your job costs $80 + $80 = $160 on Claude Fable 5.2, against $100 + $100 = $200 on Claude Fable 5.1. The cache read figures apply to these models only, as that price differs by model. When splitting the work, note that Claude Fable 5.2 and Claude Mythos 5.2 have a 1M token context window by default and allow up to 128k output tokens per request.